# Five mistaken beliefs about marking customers for EFS

On a platform that offers Enterprise Frontier Safeguards (EFS), a *mark* on a customer's user profile records that the customer is eligible. These beliefs about marks lead to wrong fixes. They concern platforms that mark their own customers, since customers who apply to Anthropic directly have no mark.

**"An empty `policy_attestations` proves there is no mark."** The field might be empty simply because the request lacked the `platform-efs-attestation-2026-11-05` beta. Retrieve the user profile with that beta before deciding. The field is `policyAttestations` in Java and PHP and `PolicyAttestations` in C# and Go.

**"A mark typed `unspecified` is invalid."** A mark made in the Claude Console might have that type, and it counts all the same.

**"Every unmarked user profile should be marked."** Mark a customer who has no mark only if you found them eligible. A user profile that stands for your whole application must not be marked.

**"The Console can always record a list match."** It can't when the **Eligibility list version** control is missing, and a customer found on the eligibility list is then marked with the API. If the control is there but lacks the version you matched against, begin by matching the customer against the newest list.

**"A missing EFS eligible control means calling Anthropic right away."** Two checks come first: whether you have the Organization Admin role, and whether your organization accepted the EFS terms. The account team is the next stop when both are true.

One situation does go to the account team: a marked customer whose EFS status, `programs.efs`, remains `null`.